Rockhopper MCP operates on files that have been enrolled in a Rockhopper workspace. Those files can come from three storage services: Microsoft OneDrive, SharePoint or Google Drive. The Claude marketplace listing also states a limit on what the product does, which is that Rockhopper does not edit cell data or formulas directly. A spreadsheet's versions, comments and reviews are within reach of its tools.